**Our runbook says to always restart the Claude Code self-hosted orchestrator after rotating its environment secret. Still necessary?**

Not always. On Claude Code v2.1.347 or later, the orchestrator (the optional autoscaling process that starts runners as sessions queue) takes a new secret from its `--environment-secret-file` while running. It confirms the change by logging `holds a new environment secret`.

Keep the restart step in three cases:

- The orchestrator runs a version earlier than v2.1.347.
- It reads the secret from a variable.
- It reads the secret from a Kubernetes `subPath` mount.

Whichever case applies, get the new secret in place before the old one expires, because Anthropic then refuses the orchestrator's polls and it exits. Self-hosted environments are in public beta on Team and Enterprise plans.